**How to Write a Retriever Class for Multi-Index RAG in Python**

This procedure follows the pattern in the Claude Academy course on Claude with Google Cloud's Vertex AI. It assumes two working indexes for a retrieval-augmented generation (RAG) pipeline: `VectorIndex` for embedding search and `BM25Index` for keyword search. Both offer `add_document()`, which adds a text chunk, and `search()`, which returns chunks and scores. That matching interface lets one class drive both.

```python
class Retriever:
    def __init__(self, *indexes):
        self._indexes = list(indexes)
    
    def add_document(self, document):
        for index in self._indexes:
            index.add_document(document)
    
    def search(self, query_text, k=1, k_rrf=60):
        # Get results from all indexes
        all_results = [index.search(query_text, k) for index in self._indexes]
        
        # Apply reciprocal rank fusion
        # ... merge logic here ...
```

1. **Store the indexes.** The constructor accepts them through `*indexes` and keeps them as a list in `self._indexes`.
2. **Fan out new documents.** `add_document` loops over the list so every index receives the same chunk.
3. **Query every index.** `search` collects one result set per index in `all_results`.
4. **Fill in the merge logic.** This step applies Reciprocal Rank Fusion (RRF), which scores a document from its rank positions. The course's notebook version builds `doc_ranks` to track each document's rank across all results, defines `calc_rrf_score` to compute the combined score, and keeps documents scoring above 0. It then returns the top-k documents sorted by combined score.
5. **Validate inputs.** The notebook version raises errors when no indexes are given, when the query text is not a string, when `k` is not positive, and when `k_rrf` is negative.